Setting up shared workstations, Carmen wants every checkout to sign in to claude.ai the same way and to use a common plugin folder. She writes both into the repository's `.claude/settings.json`, and Claude Code applies neither.

Two groups of variables are closed to the `env` block of Claude Code's project and local settings. One group changes how Claude Code starts or syncs, such as `CLAUDE_CODE_PROCESS_WRAPPER`, `CLAUDE_CODE_SYNC_SKILLS`, `CLAUDE_CODE_SYNC_PLUGINS`, `CLAUDE_CODE_PLUGIN_CACHE_DIR`, and `CLAUDE_CODE_PLUGIN_SEED_DIR`. The other sets the claude.ai sign-in, such as `CLAUDE_CODE_OAUTH_TOKEN`, `CLAUDE_CODE_OAUTH_REFRESH_TOKEN`, and `CLAUDE_CODE_OAUTH_SCOPES`. A checked-out repository shouldn't control these, so Claude Code drops them and logs a warning visible with `claude --debug`.

Carmen sets them in the shell, user settings (`~/.claude/settings.json`), or managed settings. Any value in `env` is plain text in the file and reaches every subprocess Claude Code starts.